**`PreModelSwitch` and `PreSkillShellCommand` decisions**

`PreModelSwitch` runs in Claude Code before a requested model switch. Its hook returns `permissionDecision` (allow, deny, or ask) and `permissionDecisionReason` inside `hookSpecificOutput`, and a top-level `decision: "block"` also cancels the switch. `PreSkillShellCommand` runs before a shell command in a loading skill. It accepts `permissionDecision` and `permissionDecisionReason`, or a top-level `decision`, but the hook can only block.